Two events end the life of a file stored with the Claude Files API: the file reaches its expiration time, `expires_at`, or you delete it. Deletion is permanent, with no recovery. API access ends shortly afterward, yet Messages API calls that are still active, along with their tool uses, may still hold the file. Anthropic's data retention policy governs how user-deleted files are deleted. The endpoint for the operation is `DELETE /v1/files/{file_id}`.